**The Go proxy already has the module version I need, and only the checksum step fails. Do I still have to allowlist its host and set `GOPRIVATE`?**

You can skip both. In a Claude Managed Agents (beta) cloud sandbox with `limited` networking, a module from outside the well-known public hosts normally needs its host in `allowed_hosts` and a `GOPRIVATE` setting. When `proxy.golang.org` has the version cached, though, only the lookup at `sum.golang.org` fails. Have the agent run this instead, with the module's host:

```bash
go env -w GONOSUMDB=go.example.com
```

If you end up using both settings for different modules, list every `GOPRIVATE` host in `GONOSUMDB` too. Each setting turns off verification against `sum.golang.org`, so reserve them for hosts you trust.